A music festival stores ticket scans in a SQL database, exposed to Claude as a `query_database` tool. The developer wonders what format to send rows in so that Claude's script can count entries per gate.

With programmatic tool calling on the Claude API, a tool that allows a code execution caller appears to Claude's code as an async Python function. It takes a single dict of arguments and returns a string. That string is the text of the `tool_result` the developer sends back.

When the code needs structured data, it parses the string itself:

```python
rows = json.loads(await query_database({"sql": "<sql>"}))
```

So the festival's backend can put the rows in the `tool_result` as JSON text, and `json.loads` turns them into Python objects. The setup requires the code execution tool at `code_execution_20260120` or later, `"allowed_callers": ["code_execution_20260120"]` on the tool, and a supported model such as `claude-opus-5-6`.